**Q: Where does the paperwork actually happen? I pictured our customers emailing Anthropic a ZDR request form.**

A: It happens in Anthropic's Verification Portal at https://portal.anthropic.com. When a vendor on Claude Platform has been told that its end customers apply to Anthropic directly for zero data retention (ZDR) on Covered Models, each end customer starts from an enrollment link that the vendor sends. Inside the portal, the customer opens **Programs** and fills in the Enterprise Frontier Safeguards application. The name can confuse people, but that is the correct form even for a customer that needs ZDR and nothing else. Anthropic then reviews the application, which can take several weeks.